**Q: I signed someone out via the Claude Enterprise Admin API, and our audit log shows them logging in two minutes later. How did that get through, and what should I do?**

Besides a fresh sign-in, which the member is free to make, there is a timing gap. A sign-in that was already under way can finish during `POST /v1/organizations/users/{user_id}/sign_out` (beta), or as late as 5 minutes after it. When the audit log export or the Compliance API's Activity Feed shows the person signing in after your request, send the request again.

Sign-ins to apps such as Claude Code aren't recorded in either place. If the person was signing in to an app, wait 5 minutes and resend.